**Q: Both our MCP server and our OAuth authorization server are internal-only. With a Claude Enterprise tunnel, is login still needed, and can it even work?**

Yes to both. A Claude Enterprise MCP tunnel serves only the organization that created it, but the tunnel does not authenticate callers. Checking who is calling remains the job of each Model Context Protocol (MCP) server, so require OAuth authentication on every server behind the tunnel.

A private authorization server doesn't block this. In that situation you set up OAuth sign-in through the tunnel. If the stack has routes to several servers, apply the requirement to each of them, since the tunnel adds no caller check for any route.